**Q: I'm new to this topic and "sovereign workloads" sounds abstract to me. Did Anthropic give any concrete examples of organizations that would want Claude running in their own data centers?**

A: It gave three when it announced Claude via AWS AI Factories, the offering that runs Claude on premises on infrastructure AWS builds and operates. The first is chip makers protecting sensitive IP. The second is trading firms running a proprietary strategy. The third is national agencies that need sovereign infrastructure for cyber defense. Anthropic says all three could benefit from running Claude on critical workloads. These are offered as types of organizations that could benefit, among the customers across industries who want to run the most capable AI models in their own data centers.